At a regional library system, the mail relay offers STARTTLS on port 2525 instead of the usual one. The developer of its cataloging agents is used to tools with a single "server" box, where he would append the port after a colon.

A self-hosted Claude Managed Agents server keeps the two parts of the SMTP address apart. `mail.host` holds the hostname or IP address and must not contain a port. The number goes in `mail.port`, which is `587` when unset. His settings file gets one line for each:

```yaml
mail:
  host: relay.example.com
  port: 2525
  from: cma-server@example.com
  recipients:
    - catalog-ops@example.com
```

The relay needs no sign-in, so he sets neither a username nor a password. Its certificate must match `relay.example.com`. Port `465` is not an option, because the server doesn't start with that value.